Which features of a gardening-advice app still run on older Claude models that can't be told where to process a request? The developer has tried keeping a list by hand and no longer trusts it.

The usage endpoint of the legacy Usage and Cost API can isolate that traffic. Models released before February 2026, meaning those prior to Claude Opus 4.6 and Claude Sonnet 4.6, don't support the `inference_geo` request parameter. Their usage reports therefore show `"not_available"` in the `inference_geo` (data residency) dimension, and that value also works as a filter:

```bash
curl "https://api.anthropic.com/v1/organizations/usage_report/messages?\
starting_at=2026-02-01T00:00:00Z&\
ending_at=2026-02-08T00:00:00Z&\
inference_geos[]=not_available&\
group_by[]=model&\
bucket_width=1d" \
  -H "anthropic-version: 2026-10-21" \
  -H "x-api-key: $ANTHROPIC_ADMIN_KEY"
```

Grouping by model names them. The call is for Claude Console organizations with Admin API credentials; new integrations should use the Usage and Cost Analytics API (beta).